**Q: Someone told me to "turn on async tools" for our Claude Managed Agents runs. I was expecting a boolean flag in the Java SDK. What do I actually write?**

You pass a params object. Async tools are enabled per session, by calling `.asyncTools(...)` on the `SessionCreateParams` builder with a `BetaManagedAgentsSessionAsyncToolsEnabledParams`. That object is built with no fields set, so `builder().build()` is the whole expression. It lives in `com.anthropic.models.beta.sessions`, next to `SessionCreateParams`.

```java
var session = client.beta().sessions().create(SessionCreateParams.builder()
    .agent(agent.id())
    .environmentId(environment.id())
    .asyncTools(BetaManagedAgentsSessionAsyncToolsEnabledParams.builder().build())
    .title("Quickstart session")
    .build());
```

The `agent` and `environment` variables refer to an agent and an environment you created earlier through `client.beta()`.